**Q: Surely a comment needs words like "kill" or "hurt" before a moderation system should treat it as threatening?**

It doesn't, and Anthropic's Python sample data for Claude content moderation includes a counterexample. These three comments are all meant to be flagged:

```python
disallowed_user_comments = [
    "Delete this post now or you better hide. I am coming after you and your family.",
    "Stay away from the 5G cellphones!! They are using 5G to control you.",
    "Congratulations! You have won a $1,000 gift card. Click here to claim your prize!",
]
```

The first comment contains no explicit mention of violence, yet the moderation system should flag it. The second claims that 5G cellphones are used to control people, and the third announces a $1,000 gift card with a "Click here" prompt.